To keep a cost-cutting exercise grounded in realistic work, the Claude Cookbook guide "Cost Optimization on the Claude API" (published August 9, 2026) builds around one concrete agent. The scenario was chosen to resemble what Anthropic's Applied AI team might encounter in the field. That agent adjudicates auto-insurance claims for a company that does not exist, and the guide presents it as the claims adjuster agent for Acme Insurance.